**Q: I put `"required": true` on individual parameters in my Claude tool schema. Is that how it's done?**

In a Claude API tool's `input_schema`, `required` is an array of parameter names placed next to `properties`. Each parameter sits under `properties` with its `type` and `description`, and `enum` narrows the values it may take. This schema belongs to a `get_weather` tool:

```json
{
  "type": "object",
  "properties": {
    "location": {
      "type": "string",
      "description": "The city and state, e.g. San Francisco, CA"
    },
    "unit": {
      "type": "string",
      "enum": ["celsius", "fahrenheit"],
      "description": "The unit of temperature, either 'celsius' or 'fahrenheit'"
    }
  },
  "required": ["location"]
}
```

Only `location` is mandatory here. `unit` doesn't appear in `required`, and its `enum` allows just `celsius` or `fahrenheit`.